A health payer that wants a raw claims extract converted into referral packets an investigator can pick up has a tool built for that job in Anthropic's experimental Claude for Healthcare plugin. The tool never declares that fraud occurred: the wording it uses is "indicators consistent with [scheme]", and the results are meant solely for a special investigations unit (SIU) to review. This fraud, waste and abuse detector is the `skills/fraud-detection` skill in the anthropics/healthcare repository on GitHub.